# Troubleshooting: errors and conflicts with JSON outputs on the Claude API

JSON outputs are the structured outputs feature that makes Claude answer in JSON matching a schema sent in `output_config.format`.

**A 400 error on a request that sends `output_format`.**
The API's `output_format` field comes from the beta and is deprecated. The API rejects it with a 400 unless the request carries the `structured-outputs-2025-11-13` beta header. Moving the schema to `output_config.format` fixes the error and removes the need for any beta header. Adding the header keeps the old field usable.

**A `TypeError` from the Anthropic Python SDK.**
From v1.0 onward, the Python SDK raises `TypeError` when `output_format` is given a schema dictionary. Send the schema through `output_config`. Calls that give `parse()` or `stream()` a Pydantic model as `output_format=Model` are unaffected. The SDK transmits the model as `output_config`, so they need neither an edit nor a beta header.

**A 400 error after turning on citations.**
The citations feature interleaves citation blocks with text, and strict JSON schema constraints conflict with that layout. Enabling citations together with `output_config.format` therefore returns a 400. Remove one of the two from the request.

**A web search request succeeds, but the JSON has no citations.**
This is the expected result. Web search can be combined with JSON outputs without an error, and the JSON that comes back carries no citations.

**The request prefills Claude's response.**
Prefilling means supplying the opening of Claude's reply yourself. It can't be used in a request that uses JSON outputs. Delete the prefill and let the schema define the shape of the answer.